A venue change for a conference reached an event planner three ways: a Slack thread, a Teams ping and an email. She answered each one separately before noticing that they were the same question. When she runs a message sweep in Claude Cowork, a roundup of unread Slack, Teams and Gmail messages, the prompt should say how to group the results:

```
Group everything by topic, not by app.
```

The same conversation often spans several tools. The phrase "by topic, not by app" has Claude collapse the Slack thread, the Teams ping and the email into one item, so she replies once instead of three times.